A sales coach wants to replay her reps' recorded calls, hear missed messages and read the automatic summaries, all from an internal dashboard that a contractor is building over the company's Zoom sub accounts. The contractor checks which permission reaches that material.

The classic scopes reference in the Zoom plugin of Anthropic's knowledge-work-plugins repository associates it with `phone:master`, the classic OAuth scope for viewing and managing all sub accounts' Zoom Phone information. Recordings are reached through Download a phone recording and Get recording by call ID. Voicemail comes through Download a phone voicemail and Get account voicemails. Get user's call logs returns call records, and Get User AI Call Summary Detail covers the summaries. The scope also includes removal calls, namely Delete a call recording, Delete a voicemail and Delete a user's call history, so it grants more than playback.